# Decision guide: what to type for a Claude Code marketplace, by where it lives

`claude plugin marketplace add <source>` takes a GitHub repository, a git URL, a hosted `marketplace.json`, or a local path, and declares the resulting plugin marketplace in a settings file. Claude Code picks the source type and fetch method from the form of your argument, so match the form to the location.

| The marketplace lives on | Use | Result |
| :- | :- | :- |
| A server you reach over SSH | `user@host:path[.git][#ref]` | `git` source, cloned over SSH |
| Azure DevOps | The URL containing `/_git/` | `git` source, cloned |
| github.com or gitlab.com | `https://github.com/owner/repo` or `https://gitlab.com/namespace/project` (`http://` works too) | `git` source, cloned with `.git` appended |
| A nested gitlab.com subgroup | `https://gitlab.com/group/subgroup/project` | Cloned |
| Another git host | An `http://` or `https://` URL ending in `.git[#ref]` | `git` source, cloned |
| A folder on your machine | `./path`, `../path`, `/path`, or `~/path` | `directory` source, read in place |
| A local `.json` file | The same path forms | `file` source, read in place |

On Windows, paths beginning `.\`, `..\`, or `C:\` are accepted as well.

Two situations need different handling. If the host's clone URLs carry no `.git` suffix, as with AWS CodeCommit, declare a git entry in the `extraKnownMarketplaces` setting instead of running `add`. Git entries there get cloned with or without the suffix.

If you have only a bare address such as `gitlab.example.com/team/plugins`, don't pass it as written. The add fails as an invalid `owner/repo` shorthand. Prefix it with `https://`, ending it in `.git` so the repository is cloned, or point to a local path.